`display_name` on a custom Agent Skill gets its value in one of two ways on Claude Platform. Omit it at creation and it is derived from the `name` in the Skill's `SKILL.md` file. Set it explicitly and it can hold as many as 255 characters. Uniqueness within the workspace is not required, so more than one Skill may have the same value.